A teaching assistant preparing a workshop sees a script that builds lists of filings and asks whether students must run it first, and whether it could change the default set under them.

They don't have to run it. In the knowledge-wiki quickstart (anthropics/claude-quickstarts), a manifest is the list of documents for a size tier, and all five manifests ship with the folder. `manifest_core.json`, the default tier, is a fixed list.

`build_manifest.py` is an optional refresh that queries SEC EDGAR and rewrites the quickstart, mini, standard and full manifests. It never rewrites core. Order matters for anyone who wants the refresh: run `build_manifest.py` before fetching, not after. Fetching is done by `fetch_data_room.py`, for example:

```bash
python3 fetch_data_room.py --tier=core
```